**Q: I'm a backend engineer, and my manager asked me to get us ready to offer Claude's Enterprise Frontier Safeguards to customers. Can I just start clicking?**

Check two things first. Every step of the Claude Platform setup for offering Enterprise Frontier Safeguards (EFS) has to be performed by an Organization Admin, working inside the organization that carries your customers' traffic. If that isn't your role there, hand the task to someone who has it. Second, Anthropic must already have approved your company to offer EFS. Approval has a limit worth knowing: not every approved company can offer EFS for a promptable offering, so don't assume that a general approval covers that kind of product.